**Q: Which Claude models take `thinking: {"type": "between_tools"}`? A teammate says it's the general way to skip up-front thinking now.**

Your teammate is overgeneralizing: Claude Sonnet 5.5 is the only model that accepts it. Send `between_tools` to any other model and the Claude API returns a 400 `invalid_request_error` whose message starts with:

```text
"thinking.type.between_tools" is not supported for this model.
```

For those other models, omit the `thinking` field (`Thinking` in the C# and Go SDKs) or send a thinking value that the specific model accepts. When the model has thinking always on and you want as little of it as possible, set `output_config.effort` to `low`.